An on-call engineer, Tomasz, gets paged at night: the service ingesting Zoom media might be down. Before waking anyone else, he wants two quick answers from his terminal. Is it alive, and does it see the sessions it should?

The RTMS 5-Minute Preflight Runbook in the partner-built Zoom plugin (anthropics/knowledge-work-plugins) offers quick probes for a Zoom RTMS service, RTMS being backend-first media ingestion. `GET /api/health` should show the service alive, and `GET /api/pipeline/status` should show the expected active session count. The runbook gives copy/paste commands:

```bash
curl -sS "$RTMS_BASE_URL/api/health"
curl -sS "$RTMS_BASE_URL/api/pipeline/status"
```

The expected result is healthy service JSON and correct visibility of the active pipeline. Tomasz can compare the reported session count with the number of sessions he expects to be running.